**Adding one rule mid-conversation: where does it go?**

*Ten turns in, I need Claude to start answering in French. I'd tack that onto the system prompt, but I want my prompt cache to survive.*

Don't touch the top-level system prompt. On the Claude Messages API, an edit there invalidates the cached system prompt and the cached messages after it. Append a message with `{"role": "system"}` to the conversation and put the new instruction, such as "Answer in French from now on," in that message's text. Everything earlier stays identical, so the cached prefix (the opening part of the request that the cache stored) still matches. Check model support first: these mid-conversation system messages work only on supported models, and Claude Sonnet 5 is not one of them.